A game studio sends full-HD frames to Claude to locate menu items. The same 1920×1080 frame goes through in one test setup and is refused in another, which uses a different model. Both set `"transformations": { "oversized_image": "error" }` on the image block, telling the Messages API to reject an image instead of shrinking it.

The outcome depends on image limits, and the check covers every model that the request names. Models on the high-resolution tier accept a 1920×1080 frame as it is. A standard-tier model rejects it and reports 1456×819 as the target. The studio should size its frames for all the named models. If it adopts the server-side fallback beta, one guarantee holds in every mode of that feature: an image marked `"error"` is never served resized.